A developer at a logistics company wants one memory listing to send an extra beta header value, and he is unsure whether adding it will drop the values that are already being sent. He is using the `anthropic_beta_bedrock_memories` data source from the Anthropic Terraform provider, which is in public beta.

The optional `betas` argument handles this. It is a list of strings, and its values go into the `anthropic-beta` header. They are additive: the data source always sends `managed-agents-2026-04-01`, and it also sends whatever the provider's own `betas` setting contains. The values on the data source are sent on top of both.

In practice he lists only the new value in the data source's `betas`. He has no need to repeat `managed-agents-2026-04-01` there, since that value is sent in every case.